The `name` field in the `SKILL.md` frontmatter of a custom Agent Skill on Claude Platform follows four rules. Its length tops out at 64 characters. Only lowercase letters, numbers and hyphens are allowed. XML tags are excluded, and so are two reserved words, `anthropic` and `claude`. A value such as `sales-report-2` satisfies all four:

```yaml
name: sales-report-2
```